A Downloads folder holding hundreds of unsorted files, a set of inconsistently named documents, and a pile of receipts are three chores that one tool covers. The files get arranged into folders by category, the names get rewritten to a uniform pattern like YYYY-MM-DD, and the receipts, once placed in a folder, become a formatted expense report. The tool is Claude Cowork, offered on paid Claude plans. Because Claude takes real actions on the files you grant it, review its planned actions before letting it proceed.